A team rule in `./CLAUDE.md` shows up in Claude Code's context later than a personal preference in `~/.claude/CLAUDE.md`. The reason is that wider scopes come first and narrower ones follow. The organization's managed policy file leads, user instructions come next, project instructions follow those, and local instructions in `./CLAUDE.local.md` come last. This broad-to-specific sequence is the load order for CLAUDE.md instruction files.